"What comes off?" is the question Claude is told to ask every time a user wants a new item placed on a product roadmap. An existing item may be removed or may be moved, because the roadmap is treated as zero-sum against the team's capacity. The instruction belongs to the roadmap-update skill, which Anthropic includes in its product-management plugin in the anthropics/knowledge-work-plugins repository.